A site crawler for an SEO product emits a line for every broken link, sometimes dozens in a minute. The developer forwards each line to Claude as its own update, and the request count climbs with every page crawled.

The crawler runs through async tools on the Claude Messages API: the slow call is answered with `status: "running"`, and more `tool_result` blocks with the same `tool_use_id` follow. Each of those progress updates costs a request and a response from Claude. The fix is to buffer. Collect whatever arrives between requests and send it as one block, with a line break between the outputs:

```json
{
  "type": "tool_result",
  "tool_use_id": "toolu_03",
  "content": "Job 8 is still running.\nBroken: /pricing-old\nBroken: /blog/draft-2",
  "status": "running"
}
```

A message may carry only one result for each call, so joining is also required when several outputs are pending.